**Turning a thick style guide into something lean**

A magazine copy editor has a long house style guide and wants Claude Code to apply it when asked. She wonders how much should go in the main file.

Her knowledge would become a skill, and Phase 5 of `/plugin-dev:create-plugin` in the plugin-dev plugin sets out how Claude builds one. Claude asks for concrete usage examples (or uses those from Phase 3), plans resources in `scripts/`, `references/` and `examples/`, and creates `skills/<skill-name>/`. It then writes a `SKILL.md` with:

- a third-person description containing specific trigger phrases
- a lean body of 1,500-2,000 words in imperative form
- references to supporting files

Detailed content goes into reference files, which keeps the body within that length. Claude validates each skill with the skill-reviewer agent.